**`anthropic-workspace-id` and the other headers on Claude Platform on AWS**

`anthropic-workspace-id` is the header in which the Claude Platform on AWS example of the beta Create a Message endpoint (Messages API) passes a workspace ID, read from the variable `$ANTHROPIC_AWS_WORKSPACE_ID`. Alongside it the request sends the API version and the JSON content type. These headers are in addition to the AWS SigV4 signing options and the session token header.

```bash
-H 'Content-Type: application/json' \
-H 'anthropic-version: 2026-10-21' \
-H "anthropic-workspace-id: $ANTHROPIC_AWS_WORKSPACE_ID" \
```